Before sharing his first Claude Code plugin with his study group, Malik wants to know whether its files are well formed. His method so far has been to install it, see what breaks, and guess at the cause.

Claude Code has a validator for plugins and for marketplaces, the catalogs plugins are installed from. In the shell he runs:

```shell
claude plugin validate <path>
```

Inside a Claude Code session, the equivalent is `/plugin validate <path>`. When the check finds problems, it prints `Found N errors` and `Validation failed`, then exits with code 1. The messages it prints point to causes such as invalid JSON or a component path that doesn't exist.

Malik should fix a reported problem, run the command again, and repeat after each fix until it prints no errors.